With time to feature only a couple of product lines this month, a bike shop owner has to choose which ones and decide what to say. The retail boutique example of the content-strategy skill, in Anthropic's Small Business plugin, handles this under "Push hard (next 30 days)". It picks the bestselling category and one with rising sales, and gives each a "What to say" message, a recommended angle and a timeline.

Vintage leather jackets, the bestseller at 27% of revenue, get "Built to last. Investment pieces with character." The angle is a behind-the-scenes sourcing story with care and styling tips, starting mid-April for the May peak. The 90s band tees, growing 12% month-over-month for 3 months, get "Nostalgia + authenticity. No reproductions, all vintage." Their angle is a 1990s vs 2000s collector's guide, featured weekly starting now.